The startup fallback in Claude Code on Amazon Bedrock handles the case where the built-in default model is unavailable. When that happens, Claude Code switches to an earlier or lower-tier model as it starts. The fallback leaves the choice of model to Claude Code. Pinning model versions, meaning setting each alias to a specific Amazon Bedrock model ID, lets you decide when your users move to a new model.